Every Monday, Priya, an IT lead at a logistics firm, copies her Claude organization's security settings into a spreadsheet by hand and marks which ones look right. The sheet is stale as soon as someone changes a setting.

The Compliance API in the Claude API has an endpoint for this job. It returns the organization's security controls and their current results, evaluated at the time of the request. Each control comes with its attestation when the endpoint returns one. An attestation is a person's saved record about a control, such as an accepted risk.

```http
GET /v1/compliance/organizations/{organization_id}/security_posture
anthropic-version: <an available API version>
x-api-key: <API key>
```

Priya replaces `organization_id` with the organization's UUID. The response's `type` is always `security_posture`. The Compliance API must be enabled for the API key's parent organization, or the request returns 400.